**Editor's notes on a draft write-up of Claude benchmark results**

*Draft line: "Claude Opus 5.5's physics scores can be ranked against published CritPt numbers."*
Cut this. Anthropic's set is internal: 70 research-level problems adapted from CritPt, with statements corrected by expert reviewers. Claude Opus 4.6 awards partial credit against reference solutions that aren't public, so the scores aren't comparable with published results.

*Draft line: "A time cue made the physics agent 14% faster."*
Define the cue first: a sentence telling the agent that time matters, plus an elapsed-seconds clock such as `[elapsed 252s]` added before each request. Then fix the number. The 14% is an average, and one problem accounts for all of it. On the typical (median) problem, the single Claude Opus 5.5 agent used 7% less time and cost 4% less, while its score fell 3.0 points. Add the setup: four attempts per problem, an offline sandbox with Python, a shell and a file editor, and no search tools. The agent team's typical time moved 3% or less, with no clear change in score.

*Draft line: "Prompt caching lowered accuracy."*
Overstated. On the 114 tau2-bench retail tasks, two cache breakpoints, on the system prompt and the latest message, took Claude Sonnet 5 from $0.223 to $0.062 USD per task, a 72% cut. The pass rate went from 79.2% to 76.0%, and no cached run beat an uncached one. Report both facts, then add that the gap is under 4 tasks while identical cached runs scored 85 to 93 of 114, so it is too small to measure at that size.

*Draft line: "Two runs confirmed the prompt fix."*
They did not. That accuracy edit on Claude Sonnet 5 scored 79.8% on two runs and 73.7% on three fresh ones, and was reverted. Three identical runs on those 57 held-out tasks ranged from 42 to 47 passes.